**`readMcpResource()` (alpha) and `_meta` on `mcpServerStatus()`**

`readMcpResource()` is an alpha function, added in version 0.3.280 of the Claude Agent SDK for TypeScript, that reads an MCP Apps `ui://` resource from an MCP server that Claude Code connected. The same version added `_meta` to the tool entries of `mcpServerStatus()`. That field carries a tool's MCP Apps `ui` metadata, which lets a host find the tool's `ui://` resource.